**Q: I assumed I could hand Claude my Python function objects and it would work out the arguments. How does the Cookbook's customer service bot describe a tool to the Claude API?**

It describes each tool as data. In the Claude Cookbook customer service agent recipe (April 3, 2024), every client-side tool is a Python dictionary with three keys: `name`, `description` and `input_schema`. The schema has `"type": "object"`, a `properties` map giving each parameter a type and a description, and a `required` list.

```python
{
    "name": "get_customer_info",
    "description": "Retrieves customer information based on their customer ID. Returns the customer's name, email, and phone number.",
    "input_schema": {
        "type": "object",
        "properties": {
            "customer_id": {
                "type": "string",
                "description": "The unique identifier for the customer.",
            }
        },
        "required": ["customer_id"],
    },
}
```

The Python function that does the work is written separately.